**One answer per interview question**

Nadia coaches job seekers and wrote a Python practice tool with the Claude Agent SDK. It sends Claude three questions in one conversation, and she needs a separate model answer for each to print on a worksheet.

Streaming input keeps the session open for all three, and the order of her calls keeps the answers apart. She opens a `ClaudeSDKClient`, sends a message with `client.query()`, reads the reply with `receive_response()`, and sends the next message only after that loop ends:

```python
from claude_agent_sdk import ClaudeSDKClient, ResultMessage

async def main():
    async with ClaudeSDKClient() as client:
        for question in questions:
            await client.query(question)
            async for message in client.receive_response():
                if isinstance(message, ResultMessage):
                    print(f"Finished: {message.subtype}")
```

`questions` is her own list of strings. Waiting for the loop to end means that the previous response's result message has arrived before the next question goes out.